**Keeping results in the terminal**

Hana writes firmware and prefers to read Claude Code's output in her terminal. She doesn't want sessions turned into web pages, and she would rather not hand-edit JSON to say so.

The feature she wants off is the Artifact tool, which publishes session output as a private web page on claude.ai. Hana can run `/config` and turn the **Artifacts** row off. Claude Code then writes `enableArtifact` to her user settings, `~/.claude/settings.json`, and clears the deprecated `disableArtifact` key that `enableArtifact` replaced.

Her colleague Sam uses artifacts most days and wants the tool off for a single pairing session only. He can leave his settings alone and set `CLAUDE_CODE_DISABLE_ARTIFACT` to `1`, which turns the Artifact tool off for one session.